List Bundle Domains, the beta Claude API endpoint that lists the hosts a Claude Tag Bundle allows or blocks, has four specific error codes. Each one arrives with HTTP status 403 and appears as the value of `error.details.error_code`:

- `api_key_scope_missing`
- `claude_tag_writes_not_enabled`
- `compliance_configuration_restricted`
- `organization_level_scoped_api_key_required`

General Claude API HTTP errors are also possible.